**Self-test: agent definitions in the Anthropic Terraform provider**

These exercises concern the beta `anthropics/anthropic` provider and use one definition of a Claude Managed Agents agent:

```hcl
resource "anthropic_beta_agent" "assistant" {
  name  = "Coding Assistant"
  model = { id = "claude-opus-5-6" }
  tools = [{
    agent_toolset_20260401 = {
      default_config = { permission_policy = { auto = {} } }
      configs = [
        { web_fetch = { enabled = false } },
        { web_search = { enabled = false } },
      ]
    }
  }]
}
```

**Exercise 1.** What is the Claude API counterpart of `{ auto = {} }`?

*Answer:* `{"type": "auto"}`. The provider moves the type tag into the key position, which is also why the `tools` entry is keyed by `agent_toolset_20260401`.

**Exercise 2.** What identifies the tool in each `configs` entry, and which tools are disabled?

*Answer:* The key is the tool's name. Both `web_fetch` and `web_search` are disabled.

**Exercise 3.** A session using this agent is waiting on a tool call. What explanation fits the definition?

*Answer:* The default permission policy is `auto`, under which a call can be held until the client either approves it or denies it.

**Exercise 4.** The team moves to Claude Managed Agents on Amazon Bedrock. Does `anthropic_beta_agent` still apply?

*Answer:* No. With `platform = "bedrock"`, only the Bedrock types are to be used, including `anthropic_beta_bedrock_agent`, `anthropic_beta_bedrock_memory_store` and `anthropic_beta_bedrock_memory`. The provider block also takes `aws_region` and `aws_account_id` and drops `organization_id`. `AWS_BEARER_TOKEN_BEDROCK` must be unset, and Terraform runs as an IAM role, not an IAM user. Arguments for the Bedrock types come from their own Terraform Registry pages.